The owner of a bike repair shop asks Claude to schedule his spring tune-up posts, but he has no idea which HubSpot plan he pays for. The answer matters because staging posts requires HubSpot Marketing Hub Professional or higher.

In Anthropic's small-business plugin, the canva-creator skill's HubSpot staging reference covers this uncertainty with a tier check. When the plan is unclear, Claude is to call:

```
GET /crm/v3/objects/companies?limit=1
```

It then checks the `subscriptionType` on the account. If the API returns a 403 on the social endpoints, the reference has Claude tell the user: "HubSpot campaign staging requires Marketing Hub Professional. Your current plan doesn't include it. I can export a scheduling CSV instead — would that work?" The shop owner would learn why staging failed and be offered a file-based route in the same message.